**Questions and answers: where your content goes when Claude reads a personal Microsoft account**

These answers concern Claude's Microsoft 365 connector with a personal account, such as Outlook.com, Hotmail, Live, or MSN. That option exists on Free, Pro, Max, and Ultra plans and isn't shown on Team and Enterprise plans.

**Does Claude move my email or files out of Microsoft?**
No. Your originals stay in your Microsoft account.

**Does anything from them stay in Claude?**
Yes. If Claude retrieves an email to summarize it, that retrieved content becomes part of your chat. Tool call results, the data that the connector's tools return, are retained in stored chats.

**Does the connector keep a cache of my files?**
It doesn't. Data is retrieved on demand, and file content isn't cached.

**Can a copy of a file ever be saved outside Microsoft 365?**
In some cases it can. Claude is able to request the original of some files and email attachments through the connector and then save a copy. That copy lands in the cloud environment or on the computer where Claude is running. The feature is rolling out gradually and isn't available to everyone.

**How do I end Claude's access?**
Go to Customize > Connectors in Claude and disconnect. You can also remove the permission from within your Microsoft account. An administrator isn't involved in a personal connection, since each person consents for their own account.